Idle cleanup and scheduled deployments both need attention when a restored self-hosted Claude Managed Agents deployment goes back into service. Idle cleanup is turned off before the restore, so check when it is safe to turn it on again. Scheduled deployments matter only if you paused them. In that case, ask their creators to unpause the ones that they still want.